Connecting Claude directly to PlanetScale databases is done through an MCP server that is both hosted and authenticated. It reaches five kinds of PlanetScale resource belonging to the user: organizations, databases, branches, schema, and the Insights data that reveals slow queries. This server is what the Claude marketplace offers under the name of the PlanetScale plugin.